A data engineer is adding a "megabytes exported this week" tile to an internal usage dashboard for Claude. His first version crashed while summing, because some records had no number where he expected one.

The figure comes from the Compliance API activity feed, `GET /v1/compliance/activities`. A `claude_artifact_exported` activity has a `size_bytes` field holding the size of the exported file in bytes, and it is null when the size is not known. The sum has to skip those records:

```python
total_bytes = sum(
    a["size_bytes"]
    for a in activities
    if a.get("type") == "claude_artifact_exported"
    and a.get("size_bytes") is not None
)
```

Here `activities` is the list collected from each page's `data`. He should keep paging until `has_more` is `false`. The total is approximate, since unknown sizes are omitted and one export can record more than one activity.